**Q: Does the authorization server for MCP need to send `iss` on the redirect?**

It should. An authorization server used for the Model Context Protocol (MCP) should return `iss`, its issuer identifier as defined in RFC 9207, in authorization responses. If it does return `iss`, it must advertise that in its metadata:

```json
"authorization_response_iss_parameter_supported": true
```

MCP clients act on both values. A client records the `issuer` from the validated metadata before opening the browser, then validates `iss` against it before exchanging the code, without normalizing either value. When the server advertises support for `iss`, the client must reject any response that leaves it out.